**File reference: what a hill-climb round writes and the rule for each file**

The `/claude-api hillclimb` loop improves a Claude-powered app by changing one thing per round and rerunning a fixed eval. Train cases are the ones read while iterating, and test cases are held out from that analysis. Each round's variant has a directory named `vN/`, where N is the variant number. Four locations carry the record.

**`_state.json`.** The round number advances after every round. The `best` entry moves only when the new round's test score is higher than the one it holds. A better train score alone leaves it untouched.

**`vN/`.** Any figure that will be reported has to be stored in this layout. The rule extends to held-out cases that someone wrote privately and to their raw results. A number that exists only in a run log does not qualify. On a machine or session that will disappear, such as a CI runner or a remote session, each round's directory is also copied to storage that lasts longer.

**`vN/results.jsonl` and `errors.jsonl`.** When spend is tracked against a budget, these files together give the cumulative total. The calculation adds `cost_usd` over every variant's results file, then adds the billed `usage` of the failed attempts in each variant's `errors.jsonl` sidecar, because a failed call was still paid for. The total is derived from the files, and no separate counter is maintained.

**`narrative.md`.** The current status table comes first. Under it sits one short paragraph, written by the model, that names the leading variant and gives the reason. The whole file is replaced once each round has been scored, since it shows the present state and is not a log that grows by appending.